A freelance grant writer used Claude while drafting a proposal for a community garden. He wants to tell his client about it, but the only line he has come up with is "AI was used in preparing this document," which says almost nothing about what really happened.

Claude Academy has a resource for this called "Writing an AI diligence statement". An AI diligence statement is a disclosure of AI use in one's work, and the resource helps people create disclosures that are transparent and specific. That addresses the weakness in his draft, which is honest but vague. He can find the resource among the "Start here" items in Claude Academy's "Collaborating with AI" collection.